**I'm new to Bronto and haven't learned how to write queries in it yet. Can I still ask Claude what's going on in production?**

Yes. The Bronto connector gives Claude direct access to your live telemetry, and you describe what you are looking for without needing the query language up front. Bronto's listing in the Claude marketplace says Claude then works the way an engineer would. It finds the relevant datasets, inspects their schemas and field values, and builds precise filters from what it sees there. After that it either searches the raw events or aggregates them into trends and percentiles, depending on what the question calls for. Your part is the plain-language description of the problem, and the query construction falls to Claude.